Public scores for a new model reveal little about how it will handle a particular scientist's work, and releases arrive frequently. What answers the question is a set of your own tasks that can be rerun on each new model, giving a verdict within minutes, paired with a decision made ahead of time about how to act if the model has improved. Claude Academy's beta course AI Fluency for Scientists has learners build this five-task benchmark under the heading "Set benchmarks for the progress that matters to you".